A per-team leaderboard at an e-commerce company credits sessions to departments, but every session owned by an agent lands in an "unknown" bucket.

Identifiers in the Compliance API line up, with one exception that explains the bucket. The `user_id` on a record from List Compliance Group Members is the same `user_...` identifier that the Activity Feed, the chat list and the remote session list accept. It also matches `user.id` on local session objects and on remote session objects owned by a user. For all of those, the leaderboard can join on the ID with no translation.

Agent-owned remote sessions differ. They carry a human's ID in `started_by_user.id` instead, and only when one is recorded. The leaderboard should compare that field with each member's `user_id` for agent-owned sessions, and keep the "unknown" bucket for sessions with no recorded human.